**Q: How can a small team like Kepler's build at that scale?**

Anthropic's April 30, 2026 article credits the separation between Claude's reasoning and Kepler's deterministic infrastructure. In Kepler Finance, a research platform that had indexed more than 26 million SEC filings, Claude handles the interpretation layer that would otherwise require many domain-specific NLP engineers. Kepler's infrastructure handles the rest. The architecture is also modular, so the team can improve the reasoning at one stage without touching the rest of the pipeline. For that reason, the article says, new capabilities that would take a large team months to ship can be built in weeks.